**Running a release as ordered steps from one slash command**

Validating, building, testing and packaging a release can be written as a single Claude Code plugin command with numbered steps. For the version supplied as `$1`, the steps call `pre-release-check.sh`, `build-release.sh`, `run-tests.sh` and `package.sh` in sequence from the plugin's scripts folder, for instance:

```markdown
!`bash ${CLAUDE_PLUGIN_ROOT}/scripts/build-release.sh $1`
```

The closing instructions ask Claude for any failures or warnings, the build artifacts location, a test results summary, next steps for deployment and a "Rollback plan if needed". Tools are declared as `allowed-tools: Bash(*), Read`. The plugin-dev command-development skill in claude-plugins-official provides this as `commands/release.md`, its "Multi-Script Workflow" example.